Work that involves a workbook, a presentation, a document, and an inbox can be covered by one conversation with Claude rather than a separate one for each Microsoft 365 app. This is possible because context is shared among Claude for PowerPoint, Word, and Outlook and Claude for Excel, the add-in that brings Claude into Excel for Pro, Max, Team, and Enterprise plans.